**The Google Docs Plugin in the Claude Marketplace**

Google Docs is a listing in the plugins section of the Claude marketplace, at claude.com/marketplace/plugins/google-docs. It connects Google Docs to Claude so that Claude can both read a user's documents and edit them. The listing carries the tagline "Edit, comment on, and summarize your documents," and its three verbs are a convenient way to sort the abilities it describes.

*Editing* covers the most ground. According to the listing, Claude can rewrite sections that already exist in a document and can add sections to it. Claude can also fix formatting. The work extends past running prose, since the listing names four further document elements that Claude can work with: tables, images, headers, and tabs.

*Commenting* concerns the feedback that surrounds a document. Once Google Docs is connected, Claude can leave comments on a document. It can also respond to suggestions in it. These two abilities run in opposite directions: leaving a comment gives feedback, while responding to a suggestion answers feedback that is already there.

*Summarizing* is the third verb. With the connection in place, Claude can read a document and produce a summary of it.

The described abilities can therefore be listed as follows:

- summarize a document
- rewrite or add sections
- fix formatting
- work with tables, images, headers, and tabs
- leave comments or respond to suggestions

All of these depend on the user first connecting Google Docs to Claude, which the listing offers through a link labeled "Add to Claude."